**Why an administrator's Claude Code hooks survive a user's off switch**

When an administrator defines hooks through managed policy settings, those hooks keep running in Claude Code even if someone disables hooks from user, project, or local settings. The off switch reaches them from one place only, the managed settings level. This is how the managed settings hierarchy governs the setting that temporarily turns hooks off without removing them, which is named `disableAllHooks`.